# Local Configuration and Browser Preview in Zoom Apps

Anthropic's knowledge-work-plugins repository on GitHub includes, under `partner-built/zoom-plugin`, a Claude plugin that helps plan, build and debug Zoom integrations. The Debugging Guide in its zoom-apps-sdk skill covers local setup, ngrok configuration and browser preview. Two of its patterns are written in the app's own files.

## Server configuration

Settings are kept in a `.env` file, which the `dotenv` package loads. The redirect value is the URL of the ngrok HTTPS tunnel plus `/auth`.

```bash
# .env (never commit this file)
ZOOM_APP_CLIENT_ID=abc123
ZOOM_APP_CLIENT_SECRET=xyz789
ZOOM_APP_REDIRECT_URI=https://xxxxx.ngrok.io/auth
SESSION_SECRET=random-secret-string-here
ZOOM_HOST=https://zoom.us
```

```javascript
// server.js
require('dotenv').config();
```

Both `.env` and `.env.local` are listed in `.gitignore` to keep them out of commits.

## Browser preview mode

Browser preview mode renders the app's interface with sample data so that it can be tested outside Zoom. The app attempts to configure the SDK in a try block. Success means it is running in Zoom, and an error sends it to the catch block, which starts the preview.

```javascript
import zoomSdk from '@zoom/appssdk';

let isInZoom = false;

async function init() {
  try {
    const config = await zoomSdk.config({
      capabilities: ['getMeetingContext', 'getUserContext'],
      version: '0.16'
    });
    isInZoom = true;
    initZoomApp(config);
  } catch (error) {
    isInZoom = false;
    initBrowserPreview();
  }
}

function initBrowserPreview() {
  const mockMeeting = { meetingID: '123456789', meetingTopic: 'Test Meeting' };
  const mockUser = { screenName: 'Dev User', role: 'host' };
  renderApp(mockMeeting, mockUser);
  console.log('Running in browser preview mode');
}
```

The mock objects stand in for the meeting and the user while the interface is being developed.